**Decision guide: what to do with the previous file store**

Your self-hosted Claude Managed Agents server now writes Files API contents to a new location, and someone asks whether the old one can go. The Files API is in preview on self-hosted servers, and its store is a bucket or, for servers on one host, a directory.

**Start from the default: keep it.** Changing stores moves nothing. Each existing file stays in the store that first received it, and a database backup holds no copy of the contents.

**Was the previous store a bucket?** Keep the bucket and keep the server's access to it. With that access, the server continues to read the older files. On Kubernetes, bucket access comes through the server's workload identity:

* Amazon S3: permission to get, put, delete, and list objects, and to abort multipart uploads
* Google Cloud Storage: the Storage Object User role
* Azure Blob Storage: the Storage Blob Data Contributor role

**Was it a directory?** Keep it, and expect its files to return a `500` error for as long as the server uses another store. Changing back to the directory ends the errors.

**Is the deployment on Docker Compose with a bucket?** Pass the server a dedicated credential for the bucket. The host's cloud role is the wrong shortcut, including as a quick way to restore access to an older bucket, because code in a session could take that role and reach every file.

| Previous store | Older files after the change | Action |
| --- | --- | --- |
| Bucket | Readable while the server has access | Keep the bucket and the access |
| Directory | `500` error until you change back | Keep the directory |